**Reusing MCP toolset configuration when a server joins mid-conversation**

Developers who already configure an MCP connector server through `default_config` and `configs` in the `tools` array have no second format to learn for adding that server partway through a Claude Messages API conversation (beta, with `inline-tools-2026-09-15` and one `mcp-client` header). The entry that would sit in `tools` moves as it is, both fields included, into the `definition` of a `tool_addition` block in a system message. That shared object is the `mcp_toolset`, shown here in its wrapper without the two configuration fields:

```json
{
  "type": "tool_addition",
  "tool": {
    "type": "tool_definition",
    "definition": { "type": "mcp_toolset", "mcp_server_name": "calendar" }
  }
}
```